# Glossary: credential terms in Claude Managed Agents

**Vault.** A store of credentials that Anthropic manages on your behalf. A session gets access to vaults through `vault_ids`, which is set when the session is created and cannot be changed afterward.

**MCP credential.** A vault entry that authenticates a connection to an MCP (Model Context Protocol) server. It comes in two types, `mcp_oauth` and `static_bearer`. No other mechanism authenticates MCP servers in Managed Agents, and the agent's `mcp_servers` array has no auth field.

**`mcp_server_url`.** The key of an MCP credential. When the agent connects to the server at this URL, the token is injected into the connection automatically.

**`mcp_oauth`.** The MCP credential type with automatic renewal. Its tokens are refreshed through the standard OAuth 2.0 `refresh_token` grant.

**`environment_variable`.** The third credential type, meant for services that take their secret from an environment variable.

**`secret_name`.** The key of an `environment_variable` credential. It is the name of the variable as the sandbox sees it.

**Placeholder.** The opaque value that sandbox code finds in that variable instead of the secret.

**Egress substitution.** The step, after a request has left the sandbox, at which the real secret takes the placeholder's position. It happens only on requests to the credential's allowed hosts, and it covers headers and body. A placeholder in the URL path is never replaced.

**Write-only field.** A secret field that you can supply but never read back, because API responses omit it. The five such fields are `token`, `access_token`, `refresh_token`, `client_secret` and `secret_value`.